**Q: Some of our PRs follow the ticket naming scheme and some really don't. How does the project-artifact plugin decide which workstream each PR belongs to, and what happens to the oddballs?**

The project-artifact skill has Claude match PRs to workstreams using two kinds of evidence: the project's branch or PR-title conventions, and the milestones in the tracker. A branch named like `<user>/abc-12-...` or a title containing `(ABC-12)` are examples of such conventions. When a PR has no confident match, Claude isn't supposed to guess a workstream for it. The PR goes into a catch-all row instead, with a note on the basis for putting it there.